**Troubleshooting the Claude Cookbook RAG evaluation code**

These entries cover the Python evaluation helpers in the Claude Cookbook guide "Retrieval augmented generation" (RAG).

**The per-query lists are shorter than the dataset.**
`evaluate_retrieval` returns `avg_precision, avg_recall, avg_mrr, f1, precisions, recalls, mrrs`, where the last three hold one value per scored question. When the retrieval function throws an exception, the helper logs `Error in retrieval function: ...` and moves on. That question contributes nothing to the lists or the averages, so the averages describe fewer questions than were submitted. Search the log for that message.

**The results list has more `True` values than the accuracy implies.**
`evaluate_end_to_end` has Claude Sonnet 5.5 judge each generated answer and looks for an `<is_correct>` tag in the reply. A reply without the tag raises a `ValueError`, handled like this:

```python
except ValueError as e:
    logging.error(f"Response parsing error: {e}")
    is_correct = "true" in response_text.lower()
    results.append(is_correct)
```

The guessed value enters `results`, but the `correct_answers` counter behind the accuracy figure is left unchanged.

**A question is marked False with no verdict printed.**
Any other exception during judging is logged as `Unexpected error: ...`, and False is recorded for that question.

**A method is missing from the comparison chart.**
`plot_performance(results_folder="evaluation/json_results", include_methods=None, colors=None)` loads all `.json` files from the folder. It passes over a file whose JSON is invalid or that has no `name` field, printing a warning for each. If `include_methods` is set, a result whose `name` is absent from that list is left off the chart, so compare the spelling of both.